## Authenticating to a collector with the model-request token

An OpenTelemetry collector can receive the same bearer token that Claude Code in the terminal gets from the organization's **Helper script**, gateway sign-in, or identity provider, when such a token exists. Two risks come with this. Whoever holds the token can make model requests as the developer, which makes it suitable only for a collector the organization itself runs. Between the token's expiry and the next model request, telemetry goes out with no valid token, and refused data is lost. The Enterprise Admin Console setting is **Collector authentication**, with the value **Reuse the inference credential**.